A contractor finishing work for a ski resort's guest concierge app hands over a single `.tf` file and prepares to wipe his machine. The resort's engineer wonders whether that file is enough to manage the Amazon S3 bucket later.

She needs more than that. The file came from the Claude Console and set up customer-owned storage for Enterprise Frontier Safeguards (EFS), a beta that keeps a workspace's Sealed Safety Data in the customer's own bucket. It contains no backend block, so Terraform's record of what it created, the state, lives in the folder where the file was applied. She asks for the entire folder, including:

- `terraform.tfstate`
- `.terraform/`
- `.terraform.lock.hcl`

Without that state, the next apply fails at the bucket, and it keeps failing until someone restores the state or runs `terraform import` for the resources.